**Q: We run LiteLLM and want the Claude add-ins for Excel and Word to go through it to Amazon Bedrock. What should the model entry look like?**

A: Give the entry the name `claude-opus-4-7` and point it at the Bedrock model ID with the `bedrock/` prefix and a region. This example `config.yaml` routes Claude for Microsoft 365 add-in requests to Claude Opus 4.7 on Bedrock in `us-east-1`:

```yaml
model_list:
  - model_name: claude-opus-4-7
    litellm_params:
      model: bedrock/us.anthropic.claude-opus-4-7
      aws_region_name: us-east-1

litellm_settings:
  drop_params: true

general_settings:
  master_key: os.environ/LITELLM_MASTER_KEY
```

Set `LITELLM_MASTER_KEY` before starting the proxy, or it accepts unauthenticated requests. LiteLLM is a third-party proxy that Anthropic does not endorse, maintain or audit, so use it at your own discretion. Don't install LiteLLM PyPI versions 1.82.7, 1.82.8 or 1.107.0, which contained credential-stealing malware.